Monitoring and troubleshooting for Claude Managed Agents self-hosted workers covers three activities: reading the queue depth, stopping sessions and workers cleanly, and fixing common failures. A worker is the process on your infrastructure that serves a `self_hosted` environment. That environment acts as a work queue, with each session enqueued as a work item for a worker to claim. Self-hosted sandboxes are in beta on every model.